**Honestly, I never added any `block_binding` config to our live Claude app. Is leaving it out okay, or is there something I have to keep an eye on?**

You can leave `thinking.block_binding.prefix_mismatch_behavior` unset, but then you need to watch production traffic for failing thinking that reached Claude. Failing thinking means a block that didn't pass the Claude API's prefix check because content before it changed.

The other approach is to log each "The block is bound to a different conversation" 400 error and handle it in code so the conversation carries on. That means sending the beta header `thinking-binding-controls-2026-08-01` with `"error"` on every request. When the error comes, you switch that one conversation to `"drop_block"` for its later requests, store that choice, and resend once.